**The Create Session request body in Claude Managed Agents**

Create Session (`POST /v1/sessions`, beta) accepts a JSON body that can include `agent`, `environment_id`, `title` and `initial_events`. `agent` takes an agent ID, and `environment_id` names the environment that defines the session's container configuration. `initial_events` is an array that can carry the first user message as a `user.message` event.

```json
{
  "agent": "agent_011CZkYpogX7uDKUyvBTophP",
  "environment_id": "env_011CZkZ9X2dpNyB7HsEFoRfW",
  "initial_events": [
    {
      "content": [
        {
          "text": "Where is my order #1234?",
          "type": "text"
        }
      ],
      "type": "user.message"
    }
  ],
  "title": "Order #1234 inquiry"
}
```